**Q: Total beginner with prompt caching. People keep mentioning "keep-alives". What are they, and do I need them?**

A keep-alive is an extra request that you send during a pause so the 5-minute prompt cache is refreshed. It is an alternative to choosing the 1-hour cache duration. In Anthropic's cost measurements, these requests were sent with `max_tokens: 1`.

Whether you need them depends on your model:

- **Claude Sonnet 5 and Claude Opus 5:** use the 1-hour duration instead.
- **Claude Opus 5.5:** keep-alives cost less than the 1-hour cache when 5% or 10% of turns followed a pause. They cost more when every turn followed a pause of 6 minutes or longer.

Count how often your own sessions pause before picking one.